Not calling `$next` is how a middleware in the Anthropic PHP SDK short-circuits a request. Middleware is code that runs around each HTTP request, and `$next` is the closure that runs the rest of the chain and sends the request. Return your own response without that call, and the remaining chain does not run and nothing is sent. One call to `$next` forwards the request. Below, `$cached` holds either a stored response object or `null`.

```php
$middleware = function (RequestInterface $request, \Closure $next) use ($cached): ResponseInterface {
    if ($cached !== null) {
        return $cached; // short-circuit: the request is not sent
    }
    return $next($request); // forward the request
};
```